**The Anthropic base URL row with an Enterprise Admin Console gateway**

The **Anthropic base URL** row of Claude Code's `/status` output is the one to read when an organization's connection in the Enterprise Admin Console is a gateway. The connection is the provider or gateway on the console's **Connection** page. For a developer who is signed in to the organization, the row should show the gateway's address. The check has a second part: no row in the `/status` output should say that the connection `isn't used`.